**`app.openLink`**

`app.openLink({url})` is a widget-to-host method on the `App` class from `@modelcontextprotocol/ext-apps` that opens a URL in a new tab. The `build-mcp-app` skill, part of the `mcp-server-dev` plugin, marks it as required for any outbound navigation from an MCP app widget. The reason lies in the iframe that holds the widget: its sandbox attribute blocks both `window.open` and `<a target="_blank">`, and a widget can neither open popups nor navigate directly.

```js
app.openLink({url})
```